**Changing what a Desktop scheduled task does, when it runs, or where**

A local scheduled task in Claude Code Desktop is not fixed once created. You might move a morning briefing from Daily to Weekdays, reword the instructions that Claude follows, point the task at a different folder, or adjust another setting. Each of these changes is available from the task's detail page, which you open by clicking the task in the scheduled tasks list, and the action to choose there is **Edit**.